A commitment to principles that carries over into the treatment of customers is one thing that a featured customer said his company really appreciated about Anthropic. He remarked on "how committed the company is to principles" and added that this "extends to how you serve customers." The speaker, quoted on Anthropic's Problem Solvers page, was Michael Truell, co-founder and CEO of Cursor.